The beta value `efs-2026-10-01` reaches the Admin API in one of two ways when you use the `ant` CLI or an Anthropic SDK for Enterprise Frontier Safeguards (beta) customer-owned storage on Amazon S3. On requests about an External Storage, which is Anthropic's record of your bucket, the tool adds `anthropic-beta: efs-2026-10-01` itself. On workspace requests that set `inference_data_privacy`, such as attach and detach, the tool leaves it out. For those, pass the value to the SDK yourself, or give the CLI this option:

```
--beta efs-2026-10-01
```